**Troubleshooting: "We use the Compliance API, but nothing gets blocked"**

**Symptom.** A team at a Claude Enterprise organization retrieves chats through the Compliance API and expects unwanted prompts to be rejected. The prompts still reach the model.

**Cause.** The team is relying on an after-the-fact feature for an inline job. The Compliance API is a retrieval tool for audit and export: it returns users, projects, files, chats, session transcripts, and activity. By the time it acts, the events in question have already occurred. The mix-up is easy to make because the Compliance API and Inference hooks are aimed at the same people, namely the security, legal, and compliance teams of Claude Enterprise organizations.

**Fix.** Add Inference hooks, the feature meant for halting a request before it gets to the model. Hooks act inline, ahead of inference, by asking an AI security server (an HTTPS service that the organization or its security vendor runs) for an allow or deny verdict. An Owner or Primary owner, who holds the `organization:manage` permission, configures them. The work includes allowing the feature for the organization, getting the server set up and tested, selecting what is checked, deciding how failures are treated, and enforcing the verdicts.

**If the concern is uploads.** Inference hooks include file checks, in beta, for files that members upload on claude.ai. They require **Check files** to be on, and they cover only some uploads.

**What to keep.** Continue using the Compliance API whenever the goal is to audit what occurred afterward.